**I asked for an 8-hour key on Claude Platform on AWS and it quit after roughly an hour. Bug?**

Probably not. Look at the AWS credential you minted it from. A short-term API key on Claude Platform on AWS expires at the shortest of three limits: the duration you requested, the expiry of the underlying credential, and 12 hours. If that credential had only an hour left, the key got an hour, because it cannot outlive the credential behind it.

To get the full 8 hours, mint the key from a credential that stays valid at least that long. The third limit is fixed, so even a long-lived credential and a 24-hour request yield no more than 12 hours.